**The `data-apikey` attribute in the Zoom Campaign-First Pattern**

`data-apikey` is the script-tag attribute that holds the API key when the Zoom web SDK file `zcc-sdk.js` is loaded. The Virtual Agent Campaign-First Pattern in the partner-built Zoom plugin (GitHub repository anthropics/knowledge-work-plugins) writes the tag like this:

```html
<script data-apikey="YOUR_API_KEY" src="https://us01ccistatic.zoom.us/us01cci/web-sdk/zcc-sdk.js"></script>
```

The value `YOUR_API_KEY` is only a placeholder and has to be replaced with a real key.